A ceramics studio's ad keeps coming back with a hand that seems cut off at the wrist and a bowl hovering above the palm. The owner doesn't want the whole prompt rewritten. The QuickDesign skill in the anthropics/claude-plugins-community repository lists small fixes for banana edits, image edits made with Nano Banana (`nano-banana-2` in its example plan).

For a severed wrist on a held object, Claude switches to a two-hand pose, "both hands cradling the X", which the skill says banana handles far more reliably than a partially occluded single hand. For a floating prop, it adds explicit contact verbs, as in "palm wrapped around the heel, fingers gripping the toe". For six fingers or an extra hand, it adds this guard clause:

```
exactly five fingers per hand, no extra digits, anatomically correct hands and wrists.
```